**Proof of control for file host approval**

Anthropic's approval of a Claude connector's file host depends on confirming that the developer controls the host. For the MCP server's domain, the request is enough. For another domain of the developer's, their own website or documentation must show that the domain is theirs. A wildcard such as `*.downloads.example.com` requires that the domain is theirs and that they control every name under it. If `downloads.example.com` is also used, it is added separately. These hosts serve file transfers, which use an experimental MCP extension.